**My onboarding script for Enterprise Frontier Safeguards links a Bedrock project, then immediately saves the storage settings, and sometimes that second step dies with a conflict error. Should the script tear everything down and start over?**

No teardown is needed. When `aws bedrock put-project-data-retention-storage` returns a `ConflictException` while you onboard an end customer to Enterprise Frontier Safeguards (EFS) on Amazon Bedrock, the cause is timing: Anthropic's approval hasn't made its way to AWS yet. That command is the one that saves the retention bucket and KMS key on the end customer's project. Have your script treat `ConflictException` as a signal to wait a few minutes and then run the same command again.